**Q: Our organization already uses zero data retention. I take it we can point our traffic at Claude Opus 5.6 with nothing to verify?**

Verify first. Claude Opus 5.6 (`claude-opus-5-6`) requires 30-day data retention, and the exception is for organizations that are eligible to use this model with zero data retention (ZDR). Because the exception depends on eligibility for Claude Opus 5.6 itself, an organization that uses ZDR should check that it meets the model's data retention requirement before moving traffic.

The same check applies if you reach Claude Opus 5.6 through a cloud platform. The model is offered on Amazon Bedrock (`bedrock-runtime`), Claude Platform on AWS, Claude Models on Google Cloud, and Claude in Microsoft Foundry, and users of a cloud platform should confirm they meet the requirement too.